One permanent secret sits in the config file of a tool-rental company's back-office scripts, and it is used for everything from inviting staff to replacing the list of allowed network addresses. The developer worries about what happens if that file is ever copied.

Claude Platform draws a line for exactly these calls. In a Claude Console organization, an Admin API request counts as a sensitive action when it can change who has access, weaken the organization's protections, or move its data. The developer should send those requests with an access token that has the `org:admin` scope. The token is short-lived, so a leaked copy does limited harm. By default, no type of API key can perform sensitive actions.

One request differs: `POST /v1/user_profiles/{user_profile_id}/providers/google/data_controls` needs a token with the `user:developer` or `workspace:developer` scope instead of `org:admin`.